Most people, Anthropic argues, would have their taxes filed by a seasoned professional rather than a brilliant mathematician starting from first principles, because the professional has the right expertise, not because they are smarter. Anthropic places the general-purpose agents of January 2026 in the mathematician's position: strong at novel reasoning, yet often short of important context, unable to easily take in an organization's expertise, and not learning automatically from repeated tasks. The comparison is part of its case for Agent Skills, which package domain expertise for agents.